**We've linked three vendor apps to our Claude organization. If I set a default cap, is it split among them? And what happens if I remove one app's own cap?**

It isn't split. Under Linked billing, the Claude API beta that lets apps bill usage to your organization, a spend cap limits what an app can bill you each month. The default cap applies in full to each linked app that has no cap of its own.

A member with the Admin or Billing role sets it on the Linked platforms page in the Claude Console: under **Default spend cap**, click **Set default** or **Edit**. To remove one app's cap, click the app, then **Edit spend cap**, then **Remove cap**. That app then uses the default cap, or has no cap if you haven't set a default.